Fresh snow brings a crowd to a ski resort's conditions page, where short trail reports are written by the Claude API. The developer has been paying with the $200 USD monthly API credit from her Claude Ultra plan, and she needs the reports to continue after that amount is spent.

The Billing page of the Claude Console, at `platform.claude.com/spending/billing`, offers two options: purchase credits, or turn on auto-reload. Credits included with a Max, Ultra, or Team plan are spent first, and requests then continue on purchased credits. Auto-reload adds credits to the purchased balance. It looks only at that purchased balance and reloads when it reaches her threshold, even if included credits remain.

If she does neither and the organization has no credits left, API requests stop until her next monthly credits arrive.